**Q: Which charts in the Claude Enterprise analytics dashboard can show the unified chat and Cowork usage? I can't find it in Top connectors.**

The Top connectors and Top skills cards don't include it yet, which is why you can't find it there. Usage of the new unified Claude experience, which brings chat and Cowork together on Enterprise plans, is labeled "Chat and Cowork unified" in the dashboard, and you can pick that label in four charts:

- Active users
- Active members
- Total spend
- Spend by model

For message counts per person, open the See all members table on the Overview page, which has a "Messages in Chat and Cowork unified" column.